**Q: If I ask Claude about churn or revenue through the Subbly plugin's insights piece, could it modify my store data?**

The component in question, `subbly-store-insights` in the Subbly Ecommerce Toolkit plugin, is described as answering business questions about a Subbly store from live data "without changing anything." It is meant for reading and reporting. The questions it lists include how many active subscribers the store has, how many new signups there have been, cancellations and why customers cancel, revenue, and paid invoices. Changes to a store belong to other components of the plugin, such as `subbly-catalog` for what the store sells.